**The six commands of `memory_20250818`**

A complete handler for `memory_20250818`, the client-side memory tool in the Claude API, implements six commands: `view`, `create`, `str_replace`, `insert`, `delete` and `rename`. The handler reads the `command` field of the tool input, calls the matching operation and returns a string. This Python excerpt from the Claude Cookbook's `MemoryToolHandler` shows two of the branches:

```python
def handle(self, tool_input: dict) -> str:
    cmd = tool_input.get("command")
    try:
        if cmd == "view":
            return self._view(tool_input.get("path", "/memories"))
        if cmd == "create":
            return self._create(tool_input["path"], tool_input["file_text"])
        # str_replace, insert, delete, rename follow the same pattern
        return f"Error: unknown command '{cmd}'"
    except Exception as e:
        return f"Error: {e}"
```